The `inline_agents` key appears twice in a `multiagent_20261001` block of Claude Managed Agents (beta): under `subagents` and under `workflows`. Inline agents are agents that the coordinator defines itself, on its own model with all its tools. When the roster exists to pin cheaper workers or narrow tool sets and dynamic workflows are on, disable both occurrences and repeat the workers in `workflows.predefined_agents`. In Python:

```python
multiagent={
    "type": "multiagent_20261001",
    "subagents": {"type": "enabled", "predefined_agents": [reviewer.id],
                  "inline_agents": {"type": "disabled"}},
    "workflows": {"type": "enabled", "predefined_agents": [reviewer.id],
                  "inline_agents": {"type": "disabled"}},
}
```